**Why does the MCP tunnel proxy need my own certificate and CA if cloudflared forwards to a plain `http://localhost:8080` URL?**

Because the TLS happens one layer further in. With MCP tunnels on Claude Platform (research preview), the proxy listens on `:8080` over plain WebSocket. A TLS handshake, called the inner TLS handshake, then takes place inside that WebSocket stream, using the server certificate and key that your proxy config names:

```yaml
tls:
  cert_file: /data/tls.crt
  key_file: /data/tls.key
```

Anthropic verifies that inner handshake against the CA registered for your tunnel. In the manual Docker Compose install, you generate the CA, sign the server certificate with it, and register the CA in the Claude Console. With programmatic access, the setup component generates and registers it for you.